**Telling users what a coding agent is doing between steps**

During a long run of tool calls, Claude Mythos 5.1, Claude Fable 5, and Claude Fable 5.1 write brief progress updates. A developer can receive those updates as readable text while the reasoning itself arrives with its `thinking` field empty, as it would with `"omitted"`. Expect no more than one `thinking` block ahead of any tool call. To get this output, send the beta header `thinking-display-updates-2026-08-18` and set `thinking.display` to `"updates"`, the third value, which was introduced on September 1, 2026.